What Claude may view or modify in a Bloomreach account depends on the person who signed in. If that user is not allowed to see an object, Claude cannot see it either, and the same holds for making changes. The boundary comes from the user's existing identity and access management (IAM) permissions in Bloomreach, which the Loomi Connect plugin in the Claude marketplace follows.